**`draining` ends only through an action you take**

`draining` describes a customer-owned Amazon S3 bucket after its last Claude workspace has been detached under Enterprise Frontier Safeguards (EFS, beta). The status never clears by itself. Attaching the bucket again ends it, and so does deleting its External Storage, Anthropic's record of the bucket. Until that delete finishes, leave both the bucket and Anthropic's access in place. If your organization can't delete the External Storage, speak with your Anthropic account team before removing the access.